**Q: Writing my very first `provider "anthropic"` block for the Claude API. Which IDs go in it, and how do I look them up?**

One ID is mandatory and one is optional. Every Anthropic Terraform provider block on the Claude API needs `organization_id`. You can copy it from the Organization settings page in the Claude Console, or read it from the output of `ant auth status`. The optional `workspace_id` is an ID starting with `wrkspc_`, listed under Workspaces in the Claude Console, and it adds a check on the workspace.

```hcl
provider "anthropic" {
  organization_id = "00000000-0000-0000-0000-000000000000"
  workspace_id    = "wrkspc_00000000000000000000000"
}
```

These arguments apply to the Claude API. The cloud platforms use other arguments, so don't carry this block over to them unchanged.